"Confirm Join Payload Hygiene" is step 3 of the Meeting SDK 5-Minute Preflight Runbook in the partner-built Zoom plugin of Anthropic's knowledge-work-plugins repository. It concerns the values passed to a Zoom Meeting SDK join call. Only valid values should be passed, optional fields should not be sent as undefined, and the meeting number should be normalized as a string of digits. If rendering issues appear, the step advises testing with safer default view settings.